# An Issue-Driven Coding Agent on Bedrock AgentCore

The GitHub repository anthropics/riv2025-long-horizon-coding-agent-demo holds an autonomous coding agent that turns GitHub issues into full-stack applications. It combines AWS Bedrock AgentCore, which runs the agent's container, with the Claude Agent SDK, which drives the agent session. The code was built for the AWS re:Invent 2025 demo. The repository is now archived and no longer maintained.

A build passes through a fixed chain of components:

```
GitHub Issue (with reaction)
  → issue-poller.yml (detects approved issues)
  → agent-builder.yml (acquires lock, invokes AgentCore)
  → bedrock_entrypoint.py (clones repo, resolves config)
  → claude_code.py (wraps Claude SDK, runs agent session)
  → Claude builds the app, commits to agent-runtime branch
  → deploy-preview.yml (builds and deploys to CloudFront)
```

The three `.yml` files are GitHub Actions workflows. The two Python files in the middle of the chain divide the agent's own work between them.

`bedrock_entrypoint.py` is the main orchestrator. It clones the repository, reads `PROJECT_NAME` (the environment variable that selects which project to build), works out the path of the build plan and prepares the environment. It then spawns `claude_code.py` as a subprocess. The orchestrator supports two modes: GitHub mode, where work comes from issues, and a legacy mode.

`claude_code.py` is the agent session manager. It wraps the Claude Agent SDK and loads `BUILD_PLAN.md`, which is the project specification, along with the system prompts and example tests. For the rest of the session it manages the conversation loop, screenshots and git operations. The generated application lands on the `agent-runtime` branch, from which `deploy-preview.yml` builds it and deploys it to CloudFront.